**Q: Three skills in `mcp-server-dev`. Which one first?**

Start with `build-mcp-server`. It is the entry point of Anthropic's `mcp-server-dev` plugin, a set of skills for designing and building MCP servers, and it does four jobs. It interrogates your use case. It picks a deployment model from three options: remote HTTP, MCPB (a local stdio server packaged with its runtime) or local stdio. It chooses a tool-design pattern. Finally, it routes you to a specialized skill where one is needed. The plugin's two other skills, `build-mcp-app` and `build-mcpb`, are the ones it can route to, so you don't need to decide between them before you begin.